**What order does `/setup-zoom-oauth` work in?**

The `/setup-zoom-oauth` skill, from the partner-built Zoom plugin in Anthropic's knowledge-work-plugins repository, gives Claude five steps for setting up Zoom authentication:

1. Determine the app model and who is authorizing whom.
2. Choose the correct grant flow.
3. Identify the minimum scopes for the user flow.
4. Define token storage and refresh behavior.
5. Route into the deepest relevant reference docs.

The last step carries a condition: Claude is to go into the reference documentation only after the first four points are clear. The decisions about app model, grant, scopes and tokens therefore come first, and the detailed reading follows. The primary references that the skill lists are named oauth, general and rest-api.